GoVola, a flight-search plugin in the Claude marketplace on claude.com, advertises a price-drop refund in its listing. The listing's tagline reads: "Search for the best flight offers and get refunded if the ticket price drops even after you book". By the listing's account, the refund applies when the fare falls, and it still applies once the booking has already been made.